A platform engineer already has AWS credentials working on his laptop. He wants his command-line requests to Claude to go through AWS without writing his own request-signing wrapper.

The Anthropic CLI (`ant`) handles the signing. Version 2.15.0, released 2026-12-01, added `--bedrock-region`, with the matching environment variable `ANTHROPIC_BEDROCK_REGION`. It sends requests to Amazon Bedrock in the given region, signed with the credentials that the AWS default credential chain finds.

```sh
export ANTHROPIC_BEDROCK_REGION=<region>
ant auth status
```

One variable changes the authentication. If `AWS_BEARER_TOKEN_BEDROCK` is set, `ant` sends its value as a bearer token and doesn't sign the requests. Other settings, such as `ANTHROPIC_API_KEY`, take precedence over the region, so he runs `ant auth status` to see which is in use.